**Q: I'd guess step one is running setup and the rest is cleanup. Is that how adding the second install goes when a Claude Enterprise MCP tunnel gets a new certificate option?**

Setup comes last. Adding the second install takes four steps, in this order:

1. Stay within three tunnel clients (pods and hosts across all installs), freeing a slot if needed.
2. Choose another install name and work in a new directory, so that the first install's files aren't overwritten.
3. Check whether the first install should be removed early. You skip this unless three conditions about the tunnel's certificate authorities all hold.
4. Set up the second install with the new option, following the Helm or Docker Compose setup from start to end as another install of an existing tunnel.